# Decision guide: where to run the advisor tool

The advisor tool lets a faster executor model get strategic guidance from a higher-intelligence advisor model in the middle of generation. It is in beta on select models. Three questions narrow down where and how to use it.

**Is the platform covered?** The beta runs on the Claude API, on Claude Platform on AWS, and on Claude Models on Google Cloud (Anthropic managed).

**Does the design need a Claude Mythos model?** Between the Claude API and Claude Platform on AWS, only the Claude API lists Mythos models for this feature. Each row below applies equally to the Messages API and to Claude Managed Agents, with beta status on both.

| Family | Claude API | Claude Platform on AWS |
| --- | --- | --- |
| Claude Fable | 5.2, 5.1, 5 | 5.2, 5.1, 5 |
| Claude Mythos | 5.2, 5.1, 5, Preview | None listed |
| Claude Opus | 5.6, 5.5, 5, 4.8, 4.7, 4.6 | 5.6, 5.5, 5, 4.8, 4.7, 4.6 |
| Claude Sonnet | 5.6, 5.5, 5, 4.6 | 5.6, 5.5, 5, 4.6 |
| Claude Haiku | 5.5, 4.5 | 5.5, 4.5 |

The Mythos row is the only difference between those two platforms. A design built entirely from Fable, Opus, Sonnet and Haiku models in the table finds its models listed on both.

**Is the advisor a Covered Model?** The tool is eligible for zero data retention, with restrictions on Covered Models. A Covered Model such as Claude Opus 5.6 needs 30-day data retention unless the organization qualifies to use it with zero data retention, and this holds when it serves as the advisor.